Tool search is the Claude Platform tool whose subject is other tools. It lets Claude do two things on demand: discover tools and load them. Despite the similar name, it has a different purpose from the web search tool, which searches the web and cites results. A developer working with the Claude API uses tool search when Claude should locate a tool and bring it in at the moment a task calls for it.